**Q: We use dynamic headers for OpenTelemetry in Claude Code. How often do they get refreshed, and can I make that happen sooner?**

Claude Code refreshes dynamic OpenTelemetry headers every 29 minutes by default. The interval comes from the environment variable `CLAUDE_CODE_OTEL_HEADERS_HELPER_DEBOUNCE_MS`, which takes milliseconds and defaults to 1740000. Give it a smaller number for more frequent refreshes. For a 10-minute interval on macOS, Linux, or WSL:

```bash
export CLAUDE_CODE_OTEL_HEADERS_HELPER_DEBOUNCE_MS="600000"
claude
```

An `export` lasts for that terminal session only. To apply the interval each time `claude` runs, put it under the `env` key in `settings.json` and relaunch, because OpenTelemetry monitoring keeps its startup values.